More than 6 million builders is the usage figure given in one Claude marketplace plugin listing, alongside the statement that founders and teams use the platform to make SaaS products, marketplaces, client portals and internal tools. The listing, and the claim, belong to Bubble, the visual app builder on which Claude can create web and native mobile apps.